A private key or Google Cloud service account key saved in your organization's settings stays with Anthropic. A Claude Tag self-hosted Agent Proxy, which adds credentials for sessions running inside your network, gets only a token made from the key, and the provider sets that token's lifetime. For a service your organization signed in to with OAuth as a bundle credential, the proxy gets that service's access token.